**Computer use availability, read by model family**

Platform support for the computer use tool can be looked up starting from the model. This page covers the Messages API on three groups of platforms:

- **Group A:** the Claude API, Claude Models on Google Cloud (Anthropic managed and Google managed), and Microsoft Foundry (hosted on Anthropic), which share one list.
- **Group B:** Claude Platform on AWS.
- **Group C:** Microsoft Foundry (hosted on Azure).

| Family | Group A | Group B | Group C |
| --- | --- | --- | --- |
| Claude Fable, available | 5.2, 5.1, 5 | 5.2, 5.1, 5 | none listed |
| Claude Mythos, available | 5.2, 5.1, 5 | none listed | none listed |
| Claude Opus, available | 5.6, 5.5, 5, 4.8 | 5.6, 5.5, 5, 4.8 | 5.5, 5, 4.8 |
| Claude Sonnet, available | 5.6, 5.5, 5 | 5.6, 5.5, 5 | 5.6, 5.5, 5 |
| Claude Haiku, available | 5.5 | 5.5 | 5.5 |
| Claude Opus, beta | 4.7, 4.6, 4.5 | 4.7, 4.6, 4.5 | none listed |
| Claude Sonnet, beta | 4.6 | 4.6 | none listed |
| Claude Haiku, beta | 4.5 | 4.5 | 4.5 |

Claude Mythos is the only family that separates Group A from Claude Platform on AWS, where no Mythos model has computer use listed. Microsoft Foundry hosted on Azure has the shortest list of the three, and its Opus row stops at Claude Opus 5.5.

Claude Haiku 4.5 is the one model in beta across all three groups. A beta header is a value sent with a request to turn on a feature that is not yet part of the standard API, and computer use on Claude Haiku 4.5 requires `computer-use-2025-01-24`.